Every morning, a developer at a language-learning app copies new bug tickets out of the team's issue tracker, pastes them into a prompt for an agent, and types the agent's conclusions back in by hand. He wants the agent to read and update the tickets on its own.

With self-hosted Claude Managed Agents, the fit is a Model Context Protocol (MCP) server. MCP servers give agents tools for working in other systems, and an issue tracker is a typical case. They suit two needs: agents that should read or update data in a service the team uses, and internal tools that are reachable only from the organization's own network.

He adds the MCP server's exact hostname to `mcp.allowed_hostnames` in the settings file, applies the change, and then adds the server's URL to the agent with the MCP connector.